**Is it a bug that auto-pause hits an agent that an admin already resumed? I'm drafting a ticket.**

Hold the ticket, because this is expected behavior on a self-hosted Claude Managed Agents server. Risk detection has a rule under "Pause agents automatically" that decides which agents it pauses. Resuming an agent gets it running again, but it grants no exemption from that rule. As long as the agent still meets the rule, the next check can pause it again.

Compare the agent with the rule to see why it still qualifies. When it does get paused again, you'll need an administrator: only an administrator can resume an agent that risk detection or an administrator paused.